**Q: Can I tell whether a scheduled task's prompt fired on schedule, was retried, or was started by hand? I'm using the TypeScript Agent SDK.**

Read `fireReason` on the message's `task-notification` origin. For a notification with `subkind: "scheduled-trigger"`, it says why the notification fired, as a short lowercase token such as `scheduled`, `manual`, `retry`, `catch_up` or `api`.

The value has two possible senders. Anthropic servers set it on deliveries from a cloud scheduled task, and your application sets it when it declares a scheduled run of its own. If neither sent one, the field is absent, so your code should handle a missing value. `fireReason` requires TypeScript Agent SDK v0.3.280 or later.